**Where do I choose which events Zoom sends over my WebSocket connection?**

That choice is made in your Zoom Marketplace app. The Zoom plugin, a partner-built Claude plugin in Anthropic's knowledge-work-plugins repository, gives four steps in its WebSockets event reference:

1. Go to **Feature** → **Event Subscriptions**.
2. Select **WebSockets** as the method type.
3. Check the events you want to receive.
4. Save the subscription.

For example, an app that only downloads finished cloud recordings would check `recording.completed` at step 3 and then save. If an event you expected never shows up, confirm that it is checked on that screen and that WebSockets is the selected method type.